When a product change leaves documentation pages outdated, when a growing product calls for its documentation sections to be reorganized, or when new content has to be drafted alongside the code it documents, one Claude marketplace listing presents its connector as a fit. These three use cases are the ones named for the Mintlify connector, which lets Claude search, read and edit documentation.